Rafael runs infrastructure for a small logistics company and has been handed a folder of scripts. Before he starts anything on his server, he wants to know which process stays running and which ones come and go.

In the self-hosted sandbox of the MongoDB Atlas cookbook for Claude Managed Agents (in anthropics/claude-cookbooks), the long-running process is a poller on the host. The host runs `ant beta:worker poll` directly, using the `ant` command-line tool. Each time the poller claims a work item, it invokes the script given to its `--on-work` option, here `on-work.sh`. That script uses `docker run` to start a container for the session, and the container's entrypoint is `ant beta:worker run`.

Rafael does not launch these pieces by hand. `start.sh` builds the image and then execs the host poller with `--on-work on-work.sh`:

```sh
./start.sh
```